Legacy zero data retention (Legacy ZDR) adds two actions to attaching a customer-managed encryption key (CMEK) to a Claude Platform workspace. On the Claude Console's Data retention page, select the workspace and then select **Standard data retention**, which makes **Encryption key** appear. Choose the key and click **Save**, then click **Accept** on the data retention terms.